**Why triage starts from the company's own commitments**

What a company has actually committed to cannot be replaced by general reasoning about privacy law. That is the rationale Anthropic's `use-case-triage` skill (in the `privacy-legal` plugin of anthropics/claude-for-legal) gives for making Claude load the practice configuration ahead of every triage. Three things in that configuration are authoritative: privacy policy commitments, regulatory footprint, and the criteria that trigger a privacy impact assessment (PIA). They live in `~/.claude/plugins/config/claude-for-legal/privacy-legal/CLAUDE.md`.